**`claude --teleport -p` exits 1 and dumps git commands. Why?**

Claude Code is waiting for you to switch branch yourself. Version 2.1.330, from November 20, 2026, changed `claude --teleport` so that in some setups it prints the git commands for switching branch instead of running them. With `-p`, the command exits with status 1 until the branch has been switched.

Run the git commands it printed, then run your teleport command again. The change applies only to some setups, so you may not see the printed commands everywhere you use `claude --teleport`. A script that calls it with `-p` should allow for exit status 1 when the branch hasn't been switched yet.